The Zoom Plugin for Claude needs one more step after any of its MCP access tokens is set or rotated: restart Claude Code or re-enable the plugin. Either action makes the MCP servers restart with the new environment. The rule applies to all three token variables, `ZOOM_MCP_ACCESS_TOKEN`, `ZOOM_DOCS_MCP_ACCESS_TOKEN`, and `ZOOM_WHITEBOARD_MCP_ACCESS_TOKEN`.